**Avoiding repeat payment for a static prompt**

An agent on the Claude API may send the same system prompt and tool schemas with each request. In the Claude Cookbook's insurance-claims example, these weigh about 13K tokens and were billed at full input price on every turn of every claim, although they never changed. The API can instead hold the processed prefix server-side for a limited time and let subsequent calls reuse it cheaply, on the condition that the prefix stays identical. The feature that does this is prompt caching.